**List organization users in the Claude API's Compliance API**

"List organization users" is an endpoint of the Compliance API, which is part of the Claude API. It is called with an HTTP GET request and lists the current user members of one organization. The organization is chosen through the `org_uuid` path parameter, which sits in the URL between `organizations` and `users`:

```
GET /v1/compliance/organizations/{org_uuid}/users
```

The braces mark a placeholder, so a real request puts the organization's identifier where `{org_uuid}` appears.